The recorded example runs in the Claude Cookbook recipe "Tool search with embeddings" (November 24, 2025), whose Python code sets the model to `claude-sonnet-5-5`, did not show a `tool_search` call. For the Tokyo weather question, Claude invoked `get_weather` in turn 1. For the question about investing $10,000 at 5% for 10 years with monthly compounding, it invoked `calculate_compound_interest` in turn 1. In both runs the final answer arrived in turn 2 and was built on mock tool results, such as a final amount of $16,470.09 in the investment case.